**Avoiding two inconsistencies in Grafana's API**

A dashboard exported from one Grafana instance and imported into another keeps its string identifier but not its numeric one. That is why Anthropic's grafana-api skill recommends UIDs, found on newer endpoints, over the numeric IDs of older ones, and the `uid/` path wherever dashboards, folders and datasources offer both. Timestamps need similar care because no single unit applies: `GET /api/annotations` uses ms epoch, `GET /api/v1/rules/history` uses unix seconds, and Alertmanager silences use RFC-3339.